**My script pulls effective settings from the Compliance API, and there's no `verified_domains` anywhere in the output. We definitely verified domains. What's going on?**

Check the API key. `GET /v1/compliance/organizations/{organization_id}/settings` returns `verified_domains` only to keys that are not restricted to a single organization, so a key limited to one organization won't receive it.

The setting describes the parent organization: it lists the domains verified for the parent of the organization you asked about. Every organization under that parent reports the same list, so querying sibling organizations one by one returns identical `verified_domains` data each time.